An onboarding script for a comic-book marketplace is nearly done. Its author wants the last line to make the company login the default on every new laptop, so that nobody has to choose. The team runs a self-hosted Claude Managed Agents server, and most engineers also use Claude Code.

That last line should be dropped. Logging in with `cma-server-admin login` writes an `ant` CLI profile named `cma-server`. Anyone who also uses Claude Code must make sure that a different profile is the default. Otherwise, Claude Code can send the developer's token to the Claude API.

The script's notes can tell engineers to pass `--profile cma-server` on `ant` commands, except `ant beta:worker` commands, which ignore the flag. Engineers also run `export ANTHROPIC_BASE_URL=https://cma.example.com` in one terminal kept for the server, and they never start Claude Code or `docker compose` in it.